MCP SDKs are free to implement Model Context Protocol extensions or to skip them, because extension support is not required for protocol conformance. The maintainers of each SDK decide with full autonomy which of these optional additions to the specification they support. When an SDK does support extensions, its documentation should list the supported ones, so that list is where a developer checks before relying on a particular extension.